**What error should show up if I deliberately put a wrong value in the Custom audience mapping? I assumed `invalid_request`. This is Keycloak in front of self-hosted Claude Managed Agents.**

Expect `invalid_grant`. After you change the **Custom audience mapping** value and the test agent calls a tool, the session's deployment log must have an `answer` of `invalid_grant`. The `invalid_request` answer belongs to a different test, the one that replaces the claim name in the `jwt-claim-enforcer` executor.

The mapping is on the **Advanced** tab of the deployment's Keycloak client, and it maps the identity provider to the realm's issuer URL, such as `https://keycloak.example.com/realms/tickets`. Undo the change, then confirm that the same call works. Each call needs a new session and a vault credential with every scope.